Two product groups at an agricultural-equipment company want different things from Claude Platform. The crop-advice group likes keeping data in Anthropic's storage but wants Anthropic's reviewers switched off. The dealer-tools group has its own bucket and its own staff who would like to examine flagged activity themselves.

Each request maps to a separate offering. Enterprise Data Controls, in beta on Claude Platform, suits the first group: it allows an organization to turn off Anthropic Human Review (review of automated safety findings by a small Anthropic team) on Anthropic-managed storage. Enterprise Frontier Safeguards (EFS) suits the second group: it allows an organization to bring its own storage and do its own review.

An eligible enterprise organization on Claude Platform gets both by accepting the terms from the Programs page in the Claude Console (platform.claude.com/settings/programs). Anthropic's explanation of what getting access changes should be read before accepting.